Federated connections in Claude Tag, which include connections to an OAuth 2.0 authorization server you run, work only in agent sessions such as a Slack channel. They don't work in personal sessions, which run under a person's own account. A direct message with `@Claude` is a personal session, so a test from there fails. Claude may report HTTP 403 with a reason starting `request blocked: federated connections work only in agent sessions`. Test instead from a new thread in a Slack channel where the connection applies.